**When the TypeScript MCP client calls `listTools()`**

`listTools()` is the method on the TypeScript MCP SDK's `Client` that retrieves the tools a Model Context Protocol (MCP) server offers. The client in the TypeScript "Build an MCP client" tutorial (SDK 2.0.0 or higher) calls it exactly once, inside `connectToServer`, immediately after the connection is made. As a result, this client does not follow later changes to the server's tool list.

```typescript
await this.mcp.connect(this.transport);

// The tools are listed once, here; this client doesn't follow later changes.
const toolsResult = await this.mcp.listTools();
```